# One issuer string, checked in two places

A back end that implements Sign in with Claude meets the value `https://identity.anthropic.com/users` twice in every successful sign-in. The two checks look alike, yet they protect different messages and run in different code. Sign in with Claude is a Beta Service, and these details can change during the beta.

The first meeting is on the callback, the browser redirect that returns to the app's redirect URI. Here `iss` is a query parameter, and after URL decoding it must equal the issuer string exactly. The redirect comes from `auth.claude.com`, but that host isn't the expected value. This test is the second of three. Before it comes `state`, the random value saved when the sign-in began, and after it comes a look for `error`. The expected `state` is read from the session of the browser that delivered the callback; treating the incoming `state` as a lookup key lets a forwarded link sign the user in as another person. Should `state` or `iss` be missing or wrong, the handler stops and redirects to an error page so that no code lingers in the address bar.

The second meeting is inside the ID token, the JWT that Anthropic signs. There `iss` is a claim, and a JWT library evaluates it. Most libraries verify the signature and confirm that `exp` is in the future by default. Many examine `iss` and `aud` only when the caller provides expected values, so the developer passes the issuer string and the app's client ID.

Signature verification needs two more inputs. Anthropic's public keys are found at the discovery document's `jwks_uri`. The permitted algorithm is the single one that the app uses, never the discovery document's whole list: ES256, or RS256 for an app that was switched to it.